# The Life of One Tool Call Inside a Workflow Run

Picture an agent thread in a Claude Managed Agents workflow run (beta), one of many that a background workflow has created. It needs `update_ticket`, a custom tool, meaning one that your client executes.

**The request appears.** An `agent.custom_tool_use` event reaches your stream. The session may well still be `running`, since a thread can wait on you while others work. It turns `idle` with `requires_action` when no thread is working and a thread is waiting on your client. Handle the event when it arrives rather than watching for that idle.

**The permission is read.** The event's `evaluated_permission` gives the verdict. `allow` means run the tool. `ask` means run it only once someone approves. Any other value means leave it unrun. This call says `ask`, so your client shows the approver the event's `name` and `input`.

**The decision goes out first.** In Python, the client sends:

```python
{"type": "user.tool_confirmation",
 "tool_use_id": event.id,
 "result": "allow" if allowed else "deny"}
```

A denied call stops here.

**The tool runs, if approved.** The client passes `name` and `input` to its own implementation and reports what came back:

```python
{"type": "user.custom_tool_result",
 "custom_tool_use_id": event.id,
 "content": [{"type": "text", "text": result}]}
```

Both events carry `event.id`, under different field names.

**A different kind of call.** Had the thread used a built-in or MCP tool that asks for confirmation, the request would have come as `agent.tool_use` or `agent.mcp_tool_use` with `evaluated_permission` `ask`. Code written only for custom tools needs another branch to answer those. That branch should not allow every call, because doing so makes `always_ask` act like `always_allow`.